**Troubleshooting entry: Claude Code keeps asking you to log in**

**Symptom.** Claude Code prompts for login again after a session, or shows `Login expired` repeatedly.

**First response.** The OAuth token, the credential issued when you signed in, may have expired. Run `/login` to authenticate again.

**If it recurs, check the following.**

*System clock.* Token validation relies on correct timestamps, so make sure that the machine's clock is accurate.

*A copied login.* Did you move your saved login, for example the `.credentials.json` file, to a second machine? Run `/login` separately on each machine, and don't copy the login again.

*Another program.* Software other than Claude Code may be able to use your saved login. A tool that displays your usage is one example. Quit it and run `/login`. If the logouts end, prevent that program from starting again.

**Several sessions on one machine.** Parallel Claude Code sessions on the same computer share one saved login, and they coordinate its renewal so that a single process refreshes the token at a time.

**Version note.** Before v2.1.211, waking the machine from sleep could lead two sessions to renew with the same token. That revoked the saved login, and every open session asked for a new login at once. If all your sessions lose their login together after the machine wakes, check your version with this command:

```bash
claude --version
```